`mount_path` is optional on a file resource in Claude Managed Agents (beta). When it is left out, the file is placed at `/mnt/session/uploads/<file_id>` in the session sandbox, with a file ID as the final path segment. This Python resource list omits the field:

```python
resources = [
    {"type": "file", "file_id": "file_abc123"},
]
```

The default location stays inside the same uploads directory that explicit mount paths are rooted under.